"Every access problem will come back as Forbidden," assumes the developer of a wedding-seating planner, and he writes a single handler for status 403 from the Claude API. In testing, he requests a model his organization lacks and then an early-access feature it lacks. Neither failure reaches the handler.

The Claude API reports those two cases under other codes. A model the organization cannot use normally returns 404 `not_found_error`. A beta header, meaning an `anthropic-beta` value, that the organization is not enabled for returns 400 `invalid_request_error` with this message:

```text
Unexpected value(s) `<value>` for the `anthropic-beta` header.
```

A beta value that does not exist produces the same message. His error handling therefore needs branches for 404 and 400 as well. The 403 `permission_error` branch stays for cases such as an operation that the organization or workspace may not perform.